# Architecture Review Minutes: The Expense-Entry Automation

**Topic.** Our automation enters expenses into a web application using Claude Sonnet 5 and the beta computer use tool `computer_20251124`. The group discussed what should replace it.

**Option A: stay.** When computer use left beta on the Claude API on August 19, 2026, the earlier beta versions remained available. No deadline came with that release.

**Option B: upgrade to `computer_toolset_20260801`.** Dana noted the cost. Moving an existing integration changed the request shape and the tool handling, so both the request builder and the action handler need work.

**Option C: adopt `browser_toolset_20260801`.** Marco observed that the task never leaves a web page. The browser use tool, launched August 19, 2026, operated within a browser viewport instead of a full desktop. It read the page's accessibility tree, elements, forms, and tabs. He mapped its additions beyond screenshot-and-click control to our steps:

- Form input and element references fit the expense fields.
- Tab management fits the policy page that opens separately.
- Download reporting fits the confirmation PDF.
- File upload fits the receipts, and it was opt-in, so we must enable it.

**Concern raised.** As a client toolset, browser use drove a browser hosted by the developer's application. Operations would own that browser.

**Platform check.** Finance may move billing to Google Cloud. Both toolsets reached Google Cloud on August 20, 2026, a day after the Claude API, for Claude Fable 5, Claude Mythos 5, Claude Opus 5, Claude Sonnet 5, and Claude Opus 4.8. Requests there took the same `tools` entries, so the platform question does not favor B or C.

**Decision.** Prototype option C and keep option A running until the prototype passes.